**My footnote says "pages 5–6" because Claude's citation had `start_page_number: 5` and `end_page_number: 6`, yet the quote sits entirely on page 5. Off-by-one bug?**

The values are as designed, and your footnote should read "page 5". End positions in Claude API citations are exclusive, marking the spot just past the cited range. For a `page_location` citation, used with PDFs, 5 to 6 means page 5 only; page numbers are 1-indexed. Plain text citations, of type `char_location`, work the same way with 0-indexed characters. In "The grass is green. The sky is blue.", the passage "The grass is green. " has `start_char_index: 0` and `end_char_index: 20`, and the second sentence begins at index 20.